`security_posture` responses from the Compliance API come from a new evaluation each time: calling `GET /v1/compliance/organizations/{organization_id}/security_posture` makes the endpoint evaluate every security control of the organization at that moment, and the `evaluated_at` field reports when. Evaluation at call time has one limit. A change made within the last few minutes might be absent from the results, so a recent `evaluated_at` is no guarantee that the newest edit to a setting is reflected.